To keep the Claude API credential on your own server while an Apple app calls Claude in production, point the app at a relay that adds the credential. Claude for Foundation Models, the beta Swift package that plugs Claude into Apple's Foundation Models framework, calls this mode `.proxied`. Give the relay's address as `baseURL`, and supply any headers the relay uses to authorize callers, which are sent with each request. An empty dictionary, `[:]`, suits a relay that expects none.

```swift
ClaudeLanguageModel(
  name: .sonnet5,
  auth: .proxied(headers: [:]),
  baseURL: URL(string: "https://api.example.com/claude")!
)
```